**Q: My Cardputer's WiFi connection failed at boot. I believe Claude Buddy talks to Claude Desktop over Bluetooth, so pairing should still work, correct? Where's the connect option?**

Correct. According to the m5-onboard skill in Anthropic's cwc-makers plugin, the Bluetooth Low Energy (BLE) link between the Claude Buddy app and Claude.app is local, so it works regardless of the device's WiFi state.

The connect option sits in Claude Desktop's Developer menu:

1. The first time only, choose **Help → Troubleshooting → Enable Developer Tools**. This is a one-time step that persists across launches.
2. Then choose **Developer menu → Hardware Buddy → Connect**.